**We route Claude Code through an LLM gateway under our own model alias, with `CLAUDE_CODE_DISABLE_1M_CONTEXT=1` set. Why does it still warn that the 200K limit isn't enforced?**

Check your other variables. For a model ID it doesn't recognize, such as a gateway alias, Claude Code normally compacts at the window it assumes. The warning appears when the ID is unrecognized and you have also done one of two things: set `CLAUDE_CODE_DISABLE_UNKNOWN_MODEL_WINDOW_ENFORCEMENT=1`, or raised the assumed window past 200K with `CLAUDE_CODE_MAX_CONTEXT_TOKENS`.

In this case the message adds `or update to a Claude Code version that recognizes <model>` as a remedy. Run `claude update`: a version that recognizes the ID as a 1M-context model enforces the limit with no further configuration. Setting `CLAUDE_CODE_AUTO_COMPACT_WINDOW=200000` also makes auto-compaction compact at 200K.